The task audit in Claude Academy's course AI Fluency for Small Businesses, which opens the "Mapping automation opportunities" exercise, has the learner note four things for every repetitive task listed. The first is how often the task occurs: daily, weekly or monthly. The second is how long it takes each time. The third is whether the response or process is mostly standardized or varies significantly case to case. The fourth is the consequence if the task is done imperfectly.